Someone who keeps books for clients and wants to work on them inside Claude, under the permissions their firm already uses, can look to a plugin in the Claude marketplace built for that purpose. Its listing opens with the line "Bring your client books and firm permissions into Claude." The plugin that makes this offer is Intuit Accountant Suite.